**`CLAUDE_CODE_PLUGIN_PREFER_HTTPS`**

`CLAUDE_CODE_PLUGIN_PREFER_HTTPS` is the environment variable to set when installing or updating a Claude Code plugin produces an SSH error, for example from the `/plugin` panel inside a session. Give it the value `1`, and set it in the shell from which you launch Claude Code. In Bash or Zsh, that looks like this:

```shell
export CLAUDE_CODE_PLUGIN_PREFER_HTTPS=1
claude
```